**Questions from on-call engineers about Idira SWA and the Claude API**

These answers apply to workloads that trade a JWT-SVID, the short-lived identity token issued by Idira Secure Workload Access (SWA), for an Anthropic access token through Workload Identity Federation (WIF).

*Where do I see whether my workload is exchanging tokens?*
Open the **Authentication events** tab in the Claude Console. It lists the workload's token exchanges.

*The call returned a `401` `authentication_error`. What next?*
Go to the same tab and find the failed exchange. It carries a reason, and the reason determines the fix.

*The reason is `jwt_lifetime_too_long`. Which side do I change?*
Either one. You can shorten the tokens by lowering `jwt.token_ttl` on the SWA trust domain, or you can accept longer tokens by raising the maximum lifetime of the federation issuer in the Claude Console. By default, Anthropic rejects a JWT-SVID that lasts more than `3600` seconds.

*I got a normal reply from Claude, yet the tab has no exchange for it. Is federation working?*
Not for that call. The SDK authenticated with a different credential. Unset both `ANTHROPIC_API_KEY` and `ANTHROPIC_AUTH_TOKEN`, and repeat the call.

*My workload fetches its token in code, and I can't run Python next to it. How do I read the token's claims?*
Skip the decoding script. Make a test call to the Claude API from the workload, and read the claims on the **Authentication events** tab.